Staff at a nonprofit report that the grant-writing plugin's skills do not work in claude.ai, a day after an upload timed out. The developer looks for a status flag confirming that the skills were registered and finds none. The Plugins API on Claude Platform has no field showing whether a stored upload completed registration, and failures other than `registration_pending` can also leave it incomplete.

First rule out the version's content scan and the plugin's installation settings. The remedy then depends on the pin, which a plugin gets when `served_version_id` is set to a chosen version.

For an unpinned plugin, upload the same files again, which reruns registration. For a pinned plugin, upload the files as a new version and then set `served_version_id` to it. Both steps are needed: while pinned, neither an upload nor setting the version already served registers anything.